**No summary means no trimming**

Before deleting old messages after threshold compaction on the Claude Messages API, check whether a summary exists. Sometimes none is generated, and in that case the conversation hasn't been compacted at all, so the original messages must stay. The sign is `content` equal to `null` on the `compaction` block, which the API disregards. With a summary present, earlier messages can normally go, except when an async tool call was still running at the block. The edit that produces these blocks is `compact_20260112`.